**How many IAM roles does Anthropic need for customer-owned storage on S3, and what are they called?**

Enterprise Frontier Safeguards (EFS, in beta) uses seven IAM roles when you set up customer-owned storage, which keeps a workspace's Sealed Safety Data in your own Amazon S3 bucket. The roles are how Anthropic gets access to the bucket, and each one is limited to a single kind of work. The names follow this pattern:

```
anthropic-efs-<RoleDigest>-<ending>
```

`RoleDigest` is a value of 20 characters that belongs to your particular setup. The seven endings are `ingest`, `read`, `maintenance`, `media-erasure`, `verify`, `transcripts`, and `review`.